# Decision guide: which setting to change on a self-hosted Claude Managed Agents server

Start from the behavior you want on your self-hosted Claude Managed Agents server, then change the matching key in its YAML settings file.

**You need a different listening address or port.** Change `server.addr` (`CMA_SERVER__ADDR`). Left unset, it is `127.0.0.1:8400`. A value such as `0.0.0.0:8400` uses the same format.

**Your tooling expects IDs shaped like those of the hosted service.** Set `server.id_marker` (`CMA_SERVER__ID_MARKER`) to `none`, and the server creates IDs such as `sesn_01…`. Keep the default `local` if you prefer the marked form, `sesn_local_01…`.

**The server should go on serving briefly after it is told to stop.** Give `server.shutdown_delay` (`CMA_SERVER__SHUTDOWN_DELAY`) a duration up to `5m`. During that window, the readiness probe reports `not_ready`. The default, `0s`, adds no delay.

**A rejected inference credential should be noticed sooner.** Shorten `health.check_interval` from its `60s` default, to no less than `5s`. It controls how often the server checks that credential for the readiness probe.

**A rejected credential should not make the probe fail.** While the inference provider refuses the credential, the probe answers `503`, because `health.upstream_affects_readiness` defaults to `true`. Set it to `false` to turn that behavior off.

**You run several servers on PostgreSQL and care about stream latency.** `store.event_poll_interval`, available only with `store.backend: postgres`, sets how frequently each server queries the database for new events in streamed sessions. It is also the approximate upper bound on how long another server's event waits to appear. The default is `25ms`.

```yaml
server:
  addr: 0.0.0.0:8400
  id_marker: none
  shutdown_delay: 30s
health:
  check_interval: 15s
```